**`compactionControl` as an unknown property in `@anthropic-ai/sdk` 1.0.0**

`compactionControl` is absent from the tool runner's parameters type in version 1.0.0 of `@anthropic-ai/sdk`, the first TypeScript release to use Claude API version `2026-10-21`. TypeScript therefore reports this line as an unknown property:

```typescript
const runner = client.beta.messages.toolRunner({
  // ...
  compactionControl: { enabled: true, contextTokenThreshold: 100_000 }
});
```

The related module, `@anthropic-ai/sdk/lib/tools/CompactionControl`, is removed as well. Both belonged to client-side compaction, which server-side compaction replaces.